**Q: Am I right that in anthropics/claude-code the auto permission flag applies to local actions too, not only to the published Claude Code action?**

You are, provided the local action has a `claude_args` input. The repository's `CLAUDE.md` counts two kinds of workflow step as running the Claude Code action: one with `uses: anthropics/claude-code-action`, and a local action that takes `claude_args`. Every such step passes this in `claude_args`:

```
--permission-mode auto
```

Two related instructions come with it. Allow only the tools that the job needs, and if a step already has a `--disallowedTools` list, keep that list. Auto permission mode is one of three protections that `CLAUDE.md` says to preserve when adding or editing a workflow that calls Claude.